Claude Tag domain entry changes affect work that is already in progress. A domain entry is a Bundle rule that allows or blocks Claude's network requests to named hosts, and a change to one reaches Slack threads within about a minute. Existing threads and new threads are both covered. These changes can be made with the Claude Tag API, which is in beta and limited to Claude Enterprise organizations.